List Slack Workspaces, a method of the Claude API's beta Claude Tag API, can be called with curl as shown here. The request sends no query parameters, sets a version header and a beta header, and takes the API key from the `ANTHROPIC_API_KEY` environment variable. It returns the set-up Slack workspaces the organization owns, newest first.

```bash
curl https://api.anthropic.com/v1/organizations/claude_tag/slack_workspaces \
    -H 'anthropic-version: 2026-10-21' \
    -H 'anthropic-beta: experimental-claude-tag-2026-10-21' \
    -H "Authorization: Bearer $ANTHROPIC_API_KEY"
```